**Holding the current version without editing JSON**

Gareth is a product designer who uses Claude Code on a native installation and avoids configuration files. He wants the steadier update track and wants to keep the build he has today, without looking up or typing a version number.

The `/config` menu in Claude Code does both. He switches **Auto-update channel** to stable and then selects the option to stay on his current version. Claude Code fills in that version as `minimumVersion`, the setting below which background auto-updates and `claude update` will not install anything. He therefore joins the stable channel without being moved down to an older build.

One side effect matters later. If Gareth returns to `/config` and switches the channel back to latest, Claude Code clears the minimum, so the pin he set earlier no longer applies.